**A new teammate wants the Claude Console**

When someone asks to open the Claude Console from the Claude Platform on AWS service page in the AWS Console, first decide whether they may see and act on the entire organization. Only such principals should get access. The federated sign-in is authorized by an IAM action that corresponds to no route. A workspace ARN cannot serve as its resource, so the grant uses `Resource: "*"`. The action to add is `AssumeConsole`.